An infrastructure engineer, Hana, routes her company's outbound traffic through a gateway that drops any header not on its allowlist. A developer has asked her to open up the call that lists a skill's revisions, and she wants to know which Anthropic-specific headers might need to pass through.

For List Skill Versions in the Claude API beta reference, `GET /v1/skills/{skill_id}/versions`, three headers are defined, and all three are optional. `anthropic-version` is a string, such as `2026-10-21`. `anthropic-beta` is an array of AnthropicBeta values. `anthropic-workspace-id` is a string.

Hana adds all three names to the allowlist, along with the authentication header, which on `api.anthropic.com` is `Authorization: Bearer` followed by the API key. The developer can then send whichever optional headers a request calls for.